A Java team building an insurance-claims summarizer notices a beta name on outgoing requests that nobody added: `fallback-credit-2026-07-01`. Someone proposes stripping it.

The name comes from the client-side refusal fallback middleware (beta), `BetaRefusalFallbackInterceptor` in Java, which retries declined requests on backup models. Its `betas` option lists the betas added to every request that the middleware handles, and the default is `fallback-credit-2026-07-01`. The option exists in Python, TypeScript, C#, Java and Ruby.

Setting `betas` to an empty list sends none, and refusals then arrive without a credit token, the value that the middleware otherwise attaches to its retry. That matters for streaming in Java, where a refusal with no token is returned to the caller and not retried. The team should keep the default.

Go and PHP offer no such choice: those SDKs always send `fallback-credit-2026-07-01`.